Claude Sonnet 4.6 was trained on data up until August 2025, and Claude Opus 4.6 was trained on data up until the same month. August 2025 is the knowledge cutoff of both, meaning the date where their training data ends. These two models may not be aware of later events or information, so a question about something more recent may not get an accurate answer.